# Timeline of a long Claude computer use session under Anthropic's default setup

This sequence follows an agent configured as Anthropic suggested on May 13, 2026 for the Claude 4.6 family and Claude Opus 4.7.

**Every turn.** The harness clears its prompt-cache breakpoints and places them again: one on the stable prefix and three on trailing tool results.

**As screenshots accumulate.** A cache-aware rolling buffer, set to keep_n = 3 and interval = 25, swaps older screenshots for placeholders in batches.

**Around 150k input tokens.** Server-side compaction (beta) fires and summarizes the conversation using a custom prompt. The Claude API replaces pre-compaction content on its side, but the client's local `messages` array is untouched and still contains the full history.

**Before the next turn.** The client trims its copy to match. Anthropic's example reads the applied edits in the response, finds the one of type `"compact"`, and keeps messages from `message_index_after_compaction` onward:

```python
def truncate_to_last_compaction(messages, response):
    """If the server compacted on this turn, drop pre-compaction messages
    locally so the next turn's cache prefix matches what the server sees."""
    context_mgmt = getattr(response, "context_management", None)
    if not context_mgmt or not context_mgmt.get("applied_edits"):
        return messages

    compaction = next(
        (e for e in context_mgmt["applied_edits"] if e["type"] == "compact"),
        None,
    )
    if compaction is None:
        return messages

    keep_from = compaction["message_index_after_compaction"]
    return messages[keep_from:]
```

**If that step is skipped.** Anthropic warns that the developer keeps paying for tokens the server no longer needs. The screenshot pruner also ends up operating on a message slice that differs from the server's, and this can break the cache-stable prefix.

**Across the whole session.** With breakpoints, the rolling buffer and compaction plus truncation all in place, Anthropic says a typical long-horizon session hits the prompt cache on the vast majority of turns. Total input tokens stay well below the context window, and enough history survives each compaction for the agent to keep track of its task.